Five strings are worth searching for before sending Messages API traffic to Claude Sonnet 5.6, because each can cause a 400 error. Two are tool choice values: `any` and `tool`. Replace them with an alternative to forced tool use, since Claude Sonnet 5.6 requests should set tool choice only to `auto` or `none`. The remaining three are `top_k`, `top_p` and `temperature`. These are the sampling parameters, and the fix is to remove them from the request.